**Q: Designing auth for a Claude Managed Agents project. The agent has to hit a REST API that has no MCP server. What are my options for the secret, and which should I try first?**

You have two.

1. **A vault `environment_variable` credential.** For cloud environments this is the first-class answer, so check it first. The agent's shell holds an opaque placeholder, and the real secret is swapped in at egress. Self-hosted sandboxes don't support this credential type yet.
2. **A custom tool executed host-side.** You declare the tool on the agent, and your orchestrator (the process reading the session's SSE stream) makes the authenticated call with its own credentials. Choose this when the vault credential doesn't fit, for example in a self-hosted sandbox.

The same choice applies to a CLI that needs an API key, token or service-account credential.